Price alone does not satisfy Amara, a risk analyst at a trading shop. She wants to see how holdings are spread, what very large holders are doing, what it costs to transact, and how much activity sits in contracts built on top of the coins.

The CoinMarketCap plugin in the Claude marketplace lists two groups of data for this. CoinMarketCap MCP, as the listing calls it, offers on-chain metrics including address distribution, whale tracking and transaction fees. It also lets users monitor derivatives data such as open interest, funding rates and liquidation volumes. Amara's first three questions fall under the on-chain group, and her last falls under derivatives. The listing introduces these items with "including" and "such as," so they are given as examples of each group.